# Code review: a Claude Code deep link for a deploy runbook

A teammate proposed this deep link, a `claude-cli://` URL that opens Claude Code in a new terminal window, for engineers who investigate failed deploys:

```text
claude-cli://open?cwd=/home/dana/scripts/../payments&repo=acme/payments&q=Investigate the failed deploy of payments-api.
```

**Comment 1: `repo` has no effect here.** The author expected `repo` to take over on machines that lack Dana's directory. Claude Code gives `cwd` precedence whenever both are passed and ignores `repo`, whether or not the `cwd` path exists.

**Comment 2: this `cwd` value is rejected.** The parameter takes an absolute path, and paths containing `..` segments are refused. The same applies to network and UNC paths and to paths with invisible or bidirectional control characters.

**Comment 3: `cwd` does not fit this audience.** It suits teams where everyone has the project at one absolute path, as in a standardized devcontainer or VM image. Our engineers each clone to a location of their own, which is the case `repo` is meant for. Remove `cwd`.

**Comment 4: encode `q`.** The prompt value has to be URL-encoded, so the raw spaces must go. A second line can be added with `%0A`, and the value may run to 5,000 characters at most.

Suggested replacement:

```text
claude-cli://open?repo=acme/payments&q=Investigate%20the%20failed%20deploy%20of%20payments-api.%0ACheck%20recent%20commits%20to%20main%20and%20the%20last%20successful%20build.
```

This version starts Claude Code in each reader's local clone of `acme/payments` and fills the prompt box with two decoded lines: one asks to investigate the failed deploy of payments-api, and the other asks to check recent commits to main and the last successful build.